An archivist at a regional museum wants a developer friend to build a tool that reads long scanned-and-transcribed ship logbooks and answers questions about them. Before starting, the friend needs to know how much text Claude Opus 5.5 can handle at once.

Claude Opus 5.5, named `claude-opus-5-5` in the Claude API, has a context window of 1 million tokens. The context window is the most tokens a model can take in one request, and it includes Claude's answer, so the logbook and question must come to less than that. Page counts don't give an exact token figure, so the friend checks each logbook with token counting in Python:

```python
count = client.messages.count_tokens(model="claude-opus-5-5", messages=messages)
print(count.input_tokens)
```

Longer requests also cost more, so the museum may choose a limit well below 1 million tokens.